`CLAUDE_CODE_DISABLE_MTLS_RELOAD_ON_STALE_CONNECTION` controls whether Claude Code re-reads its mTLS (mutual TLS) client certificate and key after an API request fails with a connection-level error, such as a connection reset or a TLS handshake error. Setting it to `1` stops that re-read. Rotated certificate and key files are then loaded only when Claude Code next applies settings or at the next startup. The variable requires Claude Code v2.1.232 or later.

```bash
export CLAUDE_CODE_DISABLE_MTLS_RELOAD_ON_STALE_CONNECTION=1
claude
```